**`access_denied` and `server_error` on a Claude Platform OAuth redirect**

`access_denied` and `server_error` are two values that `auth.claude.com` can place in the `error` query parameter of an app's redirect URI in Claude Platform OAuth (beta). The first reports that the person on the approval page declined the request or can't approve it. The second reports that `auth.claude.com` itself failed to process the request, and the app's response should be to ask the person to try again.